The `anthropic-user-profile-id` header is only part of the protection against a stray API key in a Linked billing app (Claude Platform OAuth, beta). Suppose that a request meant for a customer's OAuth access token goes out with the key and carries this header alone. Anthropic bills that request to you, the app's developer, exactly as it does for a request with neither the header nor the billing setting. The complete guard also needs `billing_policy` with `bill_to: "user_profile"` and the `user-profiles-billing-2026-10-01` beta header. With those, the request fails or bills the customer that the header names.